**I'm new to this, so correct me if I'm wrong: did the "How we Claude Code" workshop stop once people had finished customizing their setup?**

No, there was a comparison step planned after the setup. At Code w/ Claude 2026 San Francisco, Anthropic's developer conference, attendees of "How we Claude Code" were first to configure a real repo the way Anthropic does internally, using project context files, custom commands, hooks, and subagents. They were then to run one task in two ways: with stock Claude Code, meaning without that configuration, and with the tuned setup. Anthropic's description of the May 7, 2026 workshop put it this way: "run the same task stock versus tuned and see the difference for yourself."